A neuroscientist wants to group brain cells using expression and chromatin evidence at once, not one readout at a time. His model has finished training, and he needs clusters and a plot.

MultiVI learns a joint latent representation across RNA and ATAC, and the MultiVI reference in the scvi-tools skill of Anthropic's bio-research plugin clusters on that space. It stores the representation in the MuData object `mdata` under `X_MultiVI` and directs the neighbor calculation to it.

```python
latent = model.get_latent_representation()
mdata.obsm["X_MultiVI"] = latent

sc.pp.neighbors(mdata, use_rep="X_MultiVI")
sc.tl.umap(mdata)
sc.tl.leiden(mdata, resolution=1.0)

sc.pl.umap(mdata, color=['leiden', 'batch'], ncols=2)
```

Here `model` is the trained MultiVI model and `sc` is `scanpy`. The argument `use_rep="X_MultiVI"` selects the joint space. UMAP and Leiden clustering at `resolution=1.0` follow, and the last line draws the cells colored by cluster and by batch.